**Can I let Claude Code subagents move to a fallback model on flagged requests while my main chat still checks with me first?**

The one setting governs both. To let subagents switch when a safety classifier flags their request, run `/config`, open **Switch models when a message is flagged**, and choose **Switch automatically**. A subagent that Claude starts with the Agent tool can then re-run the flagged request on the fallback model, provided one is available. The trade-off is that your main conversation also switches without asking once you pick that option. If you keep **Ask each time** so that the main conversation pauses, subagents still don't prompt you, and they can fail with `Agent terminated early due to an API error`.